Owen uses direnv so that each service folder gets its own environment variables. After Claude Code runs `cd` into another service, its Bash commands still use the old values.

The hook event `CwdChanged` fires when the working directory changes, for example when Claude executes `cd`, which suits reactive environment management. Owen's hook, a command run at that event, writes to `CLAUDE_ENV_FILE`, which Claude Code runs as a preamble before each Bash command:

```json
{
  "hooks": {
    "CwdChanged": [
      {
        "hooks": [
          { "type": "command", "command": "direnv export bash > \"$CLAUDE_ENV_FILE\"" }
        ]
      }
    ]
  }
}
```

He pairs it with a `SessionStart` hook for the launch directory and runs `direnv allow` once wherever an `.envrc` exists. Adding a working directory mid-session, via `/add-dir` or the SDK `register_repo_root` control request, fires `DirectoryAdded`.